**The Connect GitHub dialog in Code Review setup**

**Connect GitHub** is a dialog that can open while an admin sets up Claude Code's Code Review in Organization settings > Claude Ship on claude.ai. The admin clicks **Connect**, GitHub asks for authorization of Claude, and the admin page returns with the **Add a repository** dialog open. An organization that uses GitHub Enterprise Server selects its instance in the dialog before clicking **Connect**. If **Add a repository** opens straight away instead, the GitHub account is already connected and setup moves to the next step.